**Field reference: the JSON behind a SPIRE federation with the Claude API**

Workload Identity Federation lets a SPIRE workload exchange its JWT-SVID (a signed JWT carrying its SPIFFE ID) for an Anthropic access token. A federation issuer says where the signing keys come from, and a federation rule says which tokens are accepted and which service account they map to.

*Issuer*

```json
{
  "name": "spire-prod",
  "issuer_url": "https://oidc-discovery.prod.example.com",
  "jwks": { "type": "discovery" }
}
```

- `name` is `spire-prod` in this example.
- `issuer_url` is the public URL of the SPIRE OIDC Discovery Provider.
- `jwks` of type `discovery` has Anthropic request `/.well-known/openid-configuration` at that URL, then follow the returned `jwks_uri` to the trust domain's signing keys.

*Rule*

```json
{
  "name": "spire-inference-worker",
  "issuer_id": "fdis_...",
  "match": {
    "subject_prefix": "spiffe://prod.example.com/ns/inference/sa/worker",
    "audience": "https://api.anthropic.com"
  },
  "target": {
    "type": "service_account",
    "service_account_id": "svac_..."
  },
  "workspace_id": "wrkspc_...",
  "oauth_scope": "workspace:developer",
  "token_lifetime_seconds": 600
}
```

- `issuer_id` refers to the issuer by its `fdis_...` ID.
- `match.audience` is compared with the JWT-SVID's `aud` claim. Enter the audience that the spiffe-helper sidecar was configured to request, which is `https://api.anthropic.com` on both sides here.
- `target` names the Anthropic service account (`svac_...`) that the workload maps to.
- `workspace_id` holds a `wrkspc_...` ID, and `oauth_scope` is `workspace:developer` in this example.
- `token_lifetime_seconds` applies to the access token that the exchange returns. It does not set the lifetime of the JWT-SVID. The Anthropic SDK refreshes the access token by itself before expiry.

The rule has an ID of its own, beginning with `fdrl_`. The workload receives it in the `ANTHROPIC_FEDERATION_RULE_ID` environment variable.